Two lightweight views of activity are available in beta for Claude Messages API streams with thinking. One is a series of short headings naming what Claude is working on, never more than one per `thinking_delta`. The other is only the progress notes written between tool calls, which some models produce. The thinking display setting selects them: `"titles"` for the first and `"updates"` for the second.